A relationship manager remembers a client saying in a recent meeting that market swings make her nervous and that she had just retired. The draft rebalance adds risk, and he wants to know whether those remarks will be taken into account.

If a meeting-intelligence tool such as Zocks is connected, the portfolio-rebalance-review skill in Anthropic's Claude for Financial Advisors plugin tells Claude to pull its AI results and insights for the household. Claude checks potential changes against what the client has actually expressed, such as stated risk tolerance and life events, and against the investment policy statement (IPS) on file.

A mismatch is flagged inline against the specific change it bears on, not as a general blurb at the top. A life event may suggest that the IPS itself is stale. The skill treats the tool as a sentiment and context source, never a portfolio book of record.